**I set `DISABLE_TELEMETRY` ages ago. Surely that has nothing to do with `/ship` being missing from Claude Code?**

It can be the cause. `/ship`, the command that opens a pull request and follows up on it, can be missing when a Claude Code session skips feature-flag fetching, and `DISABLE_TELEMETRY` is one variable that turns fetching off. What to do depends on the kind of session. On a third-party provider, or in a Claude apps gateway session, `/ship` needs Claude Code v2.1.331 or later, so check your version. In every other session, unset whichever variable is disabling the fetch, such as `DISABLE_TELEMETRY`.